A podcast production tool creates an agent session for each episode, and the team has decided that those sessions should have asynchronous tools switched on. The developer tries assigning `true` to the setting in Go, and the code does not compile.

In Claude Managed Agents this option is called async tools, and the Go SDK models it as a union type instead of a boolean. The `AsyncTools` field of `anthropic.BetaSessionNewParams` takes an `anthropic.BetaManagedAgentsSessionAsyncToolsParamsUnion`. Setting its `OfEnabled` variant to an empty `anthropic.BetaManagedAgentsSessionAsyncToolsEnabledParams` enables them on the session being created through the beta `client.Beta.Sessions.New` call:

```go
session, err := client.Beta.Sessions.New(ctx, anthropic.BetaSessionNewParams{
    Agent: anthropic.BetaSessionNewParamsAgentUnion{
        OfString: anthropic.String(agent.ID),
    },
    EnvironmentID: environment.ID,
    AsyncTools: anthropic.BetaManagedAgentsSessionAsyncToolsParamsUnion{
        OfEnabled: &anthropic.BetaManagedAgentsSessionAsyncToolsEnabledParams{},
    },
})
if err != nil {
    panic(err)
}
```

The field sits beside `Agent` and `EnvironmentID`, which point to an agent and an environment that already exist.